Three weeks after a dispatcher retired from a municipal waste hauler, a bin-collection recap still starts every dawn under his name. The company's developer assumed that his departure had ended it.

On a self-hosted Claude Managed Agents server, leaving or losing a role doesn't stop a person's scheduled deployments (agents run at set times). An administrator stops them permanently this way:

1. Look up the person's subject in the identity provider: the `sub` claim, or another claim if `subject_claim` was set to one.
2. List scheduled deployments with the percent-encoded subject in `created_by_ids[]`, sending both the `managed-agents-2026-04-01` and `self-hosted-2026-12-01` betas. Otherwise the list covers everyone.
3. Confirm that each result names the dispatcher as its creator.
4. Archive each one that he created.

If he also had the server API key, the administrator reviews deployments created with it too, using `server` as the subject.